The `{{USER_QUERY}}` placeholder makes Anthropic's AcmeBot role prompting example a template instead of a finished message to Claude. It marks the spot where the end user's text is filled in. The placeholder appears in the user turn, not the system prompt, on its own line between an opening and a closing XML tag:

```text
<user_query>
{{USER_QUERY}}
</user_query>
```